Two months is the lag described for falling customer sentiment: revenue may hold for now, but the drop is an early warning that reaches revenue later. A healthy-looking total can also hide fragility when a single product is responsible for the entire trend, and a funnel stage where prospects fall away sharply usually outweighs any new campaign in value. These interpretations come from the growth-pulse skill in Anthropic's Small Business plugin.